On Claude Sonnet 5.6, the model itself decides whether a request needs thinking and how much of it to do. Developers have no off switch and can't assign a token budget for thinking. Two forms of Messages API request are valid: one with no `thinking` field (`Thinking` for C# and Go SDK users), and one with `thinking: {"type": "adaptive"}`. Both run in the mode called adaptive thinking, the single mode this model supports.